**Checklist: `read_only` plus two tool limits**

`access: "read_only"` keeps a memory store unchanged, but it doesn't freeze the copy that the worker downloads into a Claude Managed Agents self-hosted sandbox (beta). Freezing that copy takes both of these steps:

1. Disable the agent's `bash` tool.
2. Give the agent no custom tool or MCP server that writes to the sandbox's filesystem.

Doing only one leaves the other route open, because neither shell commands nor sandbox-served tools are blocked locally. The `write` and `edit` tools need no extra step, as they already refuse to change files in a read-only store's directory.